# Decision Guide: Prompt, CLAUDE.md, Skill or Hook in Claude Code

Two questions decide where a rule should live in Claude Code.

**Is it institutional knowledge that must be applied consistently?** If so, write a skill, which is a folder of instructions built around a `SKILL.md` file. If the content belongs in a prompt or in `CLAUDE.md` (the file that keeps the agent's working knowledge in the repo), leave it there. This is the rule of thumb given in Claude Academy's AI-native SDLC playbook.

**Must the policy always hold?** A skill is a control, but only an advisory one. Claude becomes likely to apply the policy as it writes code, yet nothing compels a session to comply. When exceptions are unacceptable, put something deterministic behind the skill. One option is a hook, which runs on each matching action and can block it. Another is a review pass that checks the policy again at the pull request.

| Layer | Effect |
|---|---|
| Skill | Makes violations rare |
| Hook | Makes violations close to impossible by catching them at the edit |
| Same check on the pull request | Catches anything that reached the branch another way |

**Jobs that suit a hook during the build phase**, when code is being implemented:

- Stopping edits to protected paths, for example generated classes or a frozen package
- Running the formatter and linter after file edits, so that drift never accumulates
- Keeping credentials out of the diff
- Backing any skill whose policy has to hold without exception